**`isError` on a Kotlin MCP tool result**

`isError` marks a failed tool run. In the example Kotlin client for the Model Context Protocol (MCP), which uses protocol version 2025-11-25, a failing tool does not make `callTool` throw; the tool answers with this flag set on the result. The client copies the flag onto the `ToolResultBlockParam` that it sends back. That lets Claude, `claude-haiku-5-5` in this client, read the error message and try something else.

```kotlin
ToolResultBlockParam.builder()
    .toolUseId(toolUse.id())
    .content(result.content.filterIsInstance<TextContent>().joinToString("\n") { it.text })
    .apply { if (result.isError == true) isError(true) }
    .build()
```